**Q: Just checking before I try it: the Marketing plugin's sequence skill writes real, usable email text and not only outlines, yes?**

Yes. The email-sequence skill in the Marketing plugin of Anthropic's knowledge-work-plugins repository specifies body copy as a full draft that is ready to use.

It also sets the shape of that draft. The copy follows a clear hierarchy of hook, body and CTA (call to action). Paragraphs are short, with a maximum of 2-3 sentences. Formatting should be scannable, with key phrases in bold where appropriate. Where relevant, the copy includes personalization tokens, which are placeholders for recipient details such as first name, company name or product used.